Two accountants compared notes. The one on a Mac said Claude had adjusted a scheduled task without showing an approval card, while the one on Windows still got the card. Their firm used Claude Desktop as a third-party deployment with `autoModeEnabled` set to `true`.

Both were seeing intended behavior. Claude Desktop v6.28899.2 (2026-11-19) changed Auto mode in Cowork on macOS and Linux. Where `autoModeEnabled` was `true`, Auto mode's safety check, not an approval card, decided whether Claude could save a skill, request a folder or change a scheduled task. Windows kept the card.

The folder limit held: a folder outside `allowedWorkspaceFolders` was still refused. An administrator could therefore keep relying on that list for which folders Cowork tasks could get on Macs and Linux computers.